`Model`, `System` and `Tools` are three properties of the C# call `client.Beta.Agents.Create` for Claude Managed Agents (beta). `Model` takes a `BetaManagedAgentsModelConfigParams` object whose `ID` names the model, such as `"claude-opus-5-6"`. `System` holds the system prompt as a string. `Tools` is a list, and here it contains `toolset`, an agent toolset object built beforehand.

```csharp
var agent = await client.Beta.Agents.Create(new()
{
    Name = "Coding Assistant",
    Model = new BetaManagedAgentsModelConfigParams { ID = "claude-opus-5-6" },
    System = "You are a helpful coding assistant.",
    Tools = [toolset],
});
```